A museum's cataloguing agent must read scanned records from disk and query a collections database that needs a login. The developer's old prompt tells the agent to "call the file tool directly, then write code that opens the database connection itself."

Both instructions conflict with async tools in Claude Managed Agents (beta, header `managed-agents-2026-04-01`). In such a session the agent starts scripts, and the scripts make tool calls. A script has no path to files, the network, or credentials other than those calls.

A direct call doesn't help either. When the agent calls one of its tools outside a script, the call doesn't run, no event appears for it, and the agent receives an error. Rewrite the prompt so that the file reads and the database query are tool calls made from a script.